The beta namespace of Anthropic's SDKs and CLI holds the call that creates a Verification Portal enrollment link on Claude Platform on AWS. It corresponds to `POST /v1/user_profiles/{id}/enrollment_url`, and its name follows each language's style:

```
Python      client.beta.user_profiles.create_enrollment_url()
TypeScript  client.beta.userProfiles.createEnrollmentURL()
C#          client.Beta.UserProfiles.CreateEnrollmentUrl()
Go          client.Beta.UserProfiles.NewEnrollmentURL()
Java        client.beta().userProfiles().createEnrollmentUrl()
PHP         $client->beta->userProfiles->createEnrollmentURL()
Rust        client.beta().user_profiles().create_enrollment_url()
CLI         ant beta:user-profiles create-enrollment-url
```

TypeScript, Go and PHP write `URL` in capitals, while C# and Java write `Url`.